The Python, Java, Go, and Rust SDKs from Anthropic each follow their language's idioms when calling the Claude API. Python's SDK includes a sync client and an async client, along with Pydantic models. Java's SDK handles async work with `CompletableFuture` and uses the builder pattern. Go's SDK relies on context-based cancellation and functional options. Rust's SDK, which is in beta, has an async client with typed requests and typed errors.